**Picking up a truncated essay where Claude stopped**

*Beginner here! My script asked Claude for an essay and it ends mid-sentence with `stop_reason` set to `max_tokens`. Do I have to throw it away and start over?*

You can keep it. On the Claude Messages API, `max_tokens` as a stop reason means that the response reached the output limit you set. Save the text you have so far, then send a new request with three messages: your original prompt, the saved text as an assistant message, and a short request to go on. In Python:

```python
messages = [
    {"role": "user", "content": prompt},
    {"role": "assistant", "content": full_response},
    {"role": "user", "content": "Please continue from where you left off."},
]
```

Add each new piece of text to `full_response`. This pattern can lose text if the request enables Resumable Messages (beta), so resume the turn with that feature's procedure in that case.